A fintech platform team is writing a release script for Claude extensions. Some collections are filled by people uploading files, while others mirror a code repository, and the script has to treat the two differently.

In the Claude Enterprise Plugins API, the distinction is a marketplace's source. A marketplace is a container of plugins, and its source takes one of four values:

| Source | How plugins arrive |
| --- | --- |
| `manual` | Uploaded in claude.ai or, for an organization marketplace, through the Plugins API |
| `github`, `gitlab`, `public_git` | Synchronized from a Git repository the owner connected |

The script should upload only to an organization-owned `manual` marketplace. A member's personal `manual` marketplace takes its uploads in claude.ai. To look one up before acting, the team calls `GET /v1/organizations/plugin_marketplaces/{marketplace_id}` with an Enterprise Admin API key carrying `read:plugins`.